`workflows.predefined_agents` lists the worker agents for dynamic workflows on a `multiagent_20261001` agent in Claude Managed Agents (beta). It comes into play when workflows are on and the agent should not delegate to agents it defines itself. In that case `inline_agents` has to be disabled in two places, shown as setting paths with their values:

```
subagents.inline_agents: {"type": "disabled"}
workflows.inline_agents: {"type": "disabled"}
```

The developer then names the workers in `workflows.predefined_agents`.